**New here. Where does Claude's reasoning show up when I use adaptive thinking on the Claude API, and must I wait for the whole response before looking at it?**

It shows up in thinking blocks, which are what your application reads to see Claude's reasoning under adaptive thinking. Waiting isn't required, because that reasoning can be streamed as well as read. Anthropic's cookbook recipe "Work with thinking blocks" covers both, reading and streaming, and adds counting the tokens that the reasoning takes. If what you have in mind is a display for end users, the example "Streaming thinking summaries" shows a summary of Claude's thinking as it arrives and then the answer.